**Q: I'm new to this and saw the word "AI-nization" in connection with Rakuten. What does it mean?**

"AI-nization" is Rakuten's name for its strategy of weaving AI throughout its entire business operations. As Anthropic's case study on Rakuten's use of Claude Code describes it, the strategy includes building AI agents and large language models in two ways: using the best open models, and from the ground up. The case study says this gives the company a unique understanding of the technology's potential.

The term also appears in how Rakuten measures itself. "AI-nization ratio" is one of the company's key metrics, alongside innovation velocity and test coverage.